Looking over costs, an engineering manager notices an agent session that was started with no spending cap. He tries to put one on after the fact, and the request comes back rejected with the reason `budget_create_only`.

In Claude Managed Agents (beta), a budget is a session's enforced spend ceiling. The Update Session endpoint, `POST /v1/sessions/{session_id}`, can replace or remove the budget of a session that was created with one, but it cannot add a budget to a session created without one. A session that needs a ceiling has to get it at creation.

Removal is one-way too. After this body is sent, the budget cannot be re-added:

```json
{
  "budget": null
}
```

To leave an existing budget unchanged while editing other fields, he omits `budget` from the request.